**PR Steward: required approval rule**

PR Steward pushes Claude's commits to GitHub pull requests, so review rules go in place before it is turned on. On the default branch, add a GitHub ruleset rule that requires a pull request with at least one approval. In that same rule, either dismiss stale approvals when new commits are pushed or require approval of the most recent push. Two kinds of review can count as the required approval: Claude's review under a Claude Approvals policy that lets Claude approve, and an approval from a session in a self-hosted environment.